Hana maintains an in-house HTTP wrapper that her colleagues use to reach the Claude API. She is adding a method for removing vaults and has to decide which request headers the method signature should expose, and whether to mark them mandatory.

Delete a Vault (`DELETE /v1/vaults/{vault_id}`, beta) is the endpoint behind her method. Three headers are defined for it, and all three are listed as optional:

- `anthropic-version`, a string
- `anthropic-beta`, an array of `AnthropicBeta` values
- `anthropic-workspace-id`, a string

Hana types the first and third as optional strings and the second as an optional list. For defaults she follows Anthropic's example requests, which send `anthropic-version: 2026-10-21` and `anthropic-beta: managed-agents-2026-04-01`. Of those examples, only the one for Claude Platform on AWS sets `anthropic-workspace-id`, so she leaves that header unset unless a caller supplies a value.